Wagner does both selling and buying at a small packaging distributor. In one afternoon he may add a new client, prepare an offer for that client, place an order with a supplier and look up his own firm's details, all in Bling. He wants to know whether those tasks are reachable from Claude.

Bling MCP, a Claude marketplace plugin that connects a Bling ERP account to Claude, lists tools for contacts, proposals, purchasing and company data:

```
createContact
getContact
createProposal
getProposal
createPurchaseOrder
getPurchaseOrder
getCompanyBasicData
```

Contacts, proposals and purchase orders each appear here with a create tool and a get tool, and `getCompanyBasicData` is named for retrieving basic company data. The plugin's listing says that users query and manage operations in natural language without code, so Wagner states each request in plain words after signing in through OAuth.